**Q: How long does Claude Code's WebFetch cache a URL? Configurable?**

The default is 15 minutes, and it became configurable in Claude Code 2.1.233 (August 14, 2026). That release added the environment variable `CLAUDE_CODE_WEBFETCH_CACHE_TTL_MS`, which sets the TTL (time to live, or how long an entry is kept) of the WebFetch session URL cache.

Adding the variable did not alter the default. Anyone who left it unset kept the same 15-minute TTL as before. Set it when 15 minutes doesn't suit your work, for example when you are fetching a page that you keep editing during one session.